**Claude Haiku 5.5: separate requests for result and text**

Claude Haiku 5.5 needs its own sequence in one async tools situation on the Claude API: Claude has ended its turn, the application is waiting on a running custom tool call, the user writes, and a result is ready. The application sends the ready result in a request by itself. After Claude's response, it sends the user's text. The reason is that Claude Haiku 5.5 disregards a late result more often when the user's text is in the same message.